**Decision Guide: Which DataHub Tools Match the Task?**

DataHub's listing in the Claude marketplace describes DataHub's MCP server as "the context layer that makes AI agents enterprise-ready" and says that it supplies the enterprise context AI agents need to work with an organization's data. The server does this through named tools. The listing does not document them one by one, so this guide matches tasks to tools by name.

**If the task is learning how data is really used,** look to the SQL tools. The server surfaces real SQL queries for exactly this purpose, and `get_dataset_queries` is the tool named for a dataset's queries.

**If the task is writing a new query,** the other SQL-related tool, `draft_sql_for_tables`, is the closer match.

**If the task is adding a term to the business glossary,** the organization's set of defined terms, there are two candidates. `create_glossary_term` is named for creating a term, and `propose_create_glossary_term` is named for proposing that one be created.

**If the task concerns how a glossary term changes,** three tools refer to versions: `create_glossary_term_version`, `get_glossary_term_versions` and `compare_glossary_term_versions`.

**If the task is inspecting entities, fields or documents,** consider `get_entities` for entities, `list_schema_fields` for the fields of a schema and `grep_documents` for documents.

**If the task is noting something observed about metadata,** `note_metadata_observation` carries that name.

The server's tool list also includes `get_me`, which fits none of the branches above.